**Claude Tag Bundles**

A Claude Tag Bundle is a named set of access to an organization's tools, and it is how the Claude Tag API (beta, Claude Enterprise only) gives Claude access to those tools in Slack. The API attaches a Bundle to a channel or a workspace. It also changes the Bundle's instructions, GitHub repositories, loaded plugins, service credentials, and allowed or blocked domains. Bundle rules and limits determine whether the API accepts or refuses a given Bundle change.